A climbing-gym chain's membership chatbot has a script that messages Anthropic every morning while the company's bucket is reported as broken. Day three produced a third identical message.

One is enough. For customer-owned storage on the Claude API, where `external_storage.failed` arrives through organization webhooks (beta), a `status.healthy` of `false` calls for three steps:

1. Tell your Anthropic account team at once, one time for each failure. Sealed Safety Data that doesn't reach the bucket might be lost.
2. Work on fixing the bucket.
3. About a day after `status.last_checked_at`, get the bucket again with `GET /v1/organizations/external_storage/{external_storage_id}`, the `anthropic-beta: efs-2026-10-01` header, and an Admin API key or `org:admin` token.

If the value is still `false`, the loop restarts at step 2. The script should record that the account team was told and repeat only the fix and the recheck.